# Support reply: "We corrected `resource`, but the connector still uses the old value"

Thanks for the details on your Claude Enterprise connector, which reaches its MCP server through an MCP tunnel and uses a Tunnel OAuth configuration (the issuer and endpoints that an Owner sets for the connector).

You asked how to flush the old metadata. No such control exists. Claude holds a saved copy of the OAuth metadata, you can't clear it, and your correction takes effect once Claude reads the metadata again at a sign-in.

The length of the wait depends on two documents. With a Tunnel OAuth configuration, and also with split metadata, Claude stores the MCP server's metadata and the authorization server's metadata as a pair.

- If Claude can read both, a sign-in causes a fresh read of the pair once the saved copy is more than 5 minutes old.
- If reading either one fails, Claude can go on using the saved copy for up to 24 hours. You mentioned that your authorization server's document was unreachable this morning. That failure can delay your `resource` fix even if the fix is in the other document.

You also asked whether the saved copy overrides what you typed into the configuration. It doesn't: the issuer and endpoints in a Tunnel OAuth configuration are independent of it.

As for the URL that **Token endpoint** refused, the field takes only two kinds. With **Authorization endpoint** set to `https://login.example.com/authorize`, a URL such as `https://login.example.com/token` shares that origin and is accepted, and so is a URL under `tunnel.anthropic.com`. Your `https://tokens.example.com/token` is neither, so claude.ai rejects it.